# Pre-Submission Checklist for Requests Going into a Claude Message Batch

Before converting live Messages API traffic into a job for the Message Batches API (Claude Platform's asynchronous bulk-processing feature), sort each request's contents into two lists.

## Leave these in

Almost any Messages API request can be batched. These all carry over:

- Vision
- Tool use, including every server tool: web search, web fetch, code execution, MCP connectors, advisor, and tool search
- System messages
- Multi-turn conversations
- Extended thinking
- Resumable Messages, a beta feature for continuing a long response in a later request
- Most beta features

Grouping by type is unnecessary. Each request is processed independently, so an image request, a web search request and a plain text request can sit in the same batch.

## Take these out

Each item below returns a validation error in a batch request.

- [ ] **`stream: true`.** A batch delivers its results as a single file, so there is no stream to read.
- [ ] **`speed`.** This is the Fast mode parameter. Fast mode tunes synchronous latency, which has no bearing on asynchronous processing.
- [ ] **`fallbacks`.** Server-side fallback doesn't apply to batches.
- [ ] **`status` on a `tool_result` block.** It belongs to async tools, which batch requests cannot use.
- [ ] **The `wait_20261101` tool.** It is the other part of async tools and is rejected for the same reason.
- [ ] **`server_timeout_minutes`.** This beta parameter is unsupported because a batch request uses the default server timeout.
- [ ] **`max_tokens: 0`.** The minimum in a batch is `1`.

Note the distinction within tool use: tools in general are supported, and the exclusion covers async tools specifically.